**Rolling a Claude Desktop on 3P gateway configuration out to a fleet**

A fleet rollout of Claude Desktop on third-party (3P) with a self-hosted LLM gateway starts on a single device, where the settings are entered and tested. The rest of the fleet receives them through the organization's MDM (mobile device management) system, which needs a `.reg` file for Windows or a `.mobileconfig` file for macOS. Either file is produced by clicking **Export** in the app's configuration window.